Someone on a dance school's booking team copies a cURL example for creating an agent from Anthropic's hosted Managed Agents guides, hoping to set up a class-waitlist agent on the school's own server. The URL in the example still begins with `https://api.anthropic.com`, which isn't where the school's server lives.

On self-hosted Claude Managed Agents, creating an agent works as it does on the hosted service, provided the client points at the right place. For the SDK and the `ant` CLI, setting `ANTHROPIC_BASE_URL` and `ANTHROPIC_API_KEY` is enough. A raw HTTP request spells out its URL, so she swaps `https://api.anthropic.com` for `$ANTHROPIC_BASE_URL` before running it, and uses the server API key in place of a Claude API key. One more thing can get in the way: a self-hosted server may refuse the model that the request names.